**Three ways a long-running Claude agent manages context**

As an agent on the Claude API works through many turns, three separate problems can appear. Parts of the transcript stop being useful, the transcript approaches the size of the context window, and some knowledge has to outlast the conversation. Each problem has its own pattern.

*Context editing* addresses staleness. Old tool results and completed thinking accumulate turn after turn, even though the agent has moved past them. Context editing clears tool results and thinking blocks according to thresholds that you configure. Nothing is summarized, and the transcript simply stays lean.

*Compaction* addresses size. It suits conversations that are likely to reach or exceed the context window limit. Earlier context is summarized on the server into a compaction block. An application that uses compaction has to handle `response.content` correctly, and that handling is critical to the feature.

*Memory* addresses persistence. Some state must carry from one session to the next rather than living inside a single conversation. With memory, Claude reads and writes files in a memory directory, and those files survive process restarts.

The first two patterns and the third differ in scope. Context editing and compaction both act within a session: editing prunes stale turns, while compaction summarizes when the conversation is near the limit. Memory is the pattern that reaches across sessions. Because the three solve different problems, they are not mutually exclusive, and many long-running agents use all of them.